A QA engineer on WSL can see a feature flag name in a generated config file open in his editor, but Claude reports that a recursive `grep` found nothing. The file is listed in `.gitignore`.

The likely cause is which `grep` ran. In Claude Code on macOS, Linux, and WSL, `grep` in the Bash tool's shell is by default an embedded `ugrep`, and its recursive searches leave out binary files and gitignored files. His config may simply have been skipped. To include such files, he asks Claude to use the system `grep` instead:

```bash
command grep -ra
```

With his flag name added as the pattern, that search covers the gitignored config and any binary files the embedded version passed over.